The onboarding wizard of a tenant-newsletter writer shows "All set!" as soon as a property manager approves the connection. Two managers passed that screen this week, and both then got 403 `user_profile_not_billable` on their first draft.

Approval in Claude Platform OAuth linked billing (beta) can succeed for organizations that can't be charged. Some organizations billed through a cloud marketplace can link, but they aren't eligible, because the customer must pay Anthropic directly. Every request billed to them gets this error. A new organization can also link before it has billing set up, and until then it gets this `403`, not the out-of-credit `402`. That manager should buy credits at https://platform.claude.com/spending/billing, after which the app resends the request, trying again later if the purchase hasn't applied yet.

The developer can't see an organization's status, so the wizard should ask each manager how their organization pays for Claude API usage.